**Can anyone with a Claude account just install the self-hosted agents server?**

*I was under the impression that self-hosted Claude Managed Agents is open to everyone and I only need to find the download. Where do I start?*

Self-hosted Claude Managed Agents is not open by default. It requires access, and the way to request that access is to contact your Anthropic account team.

Before you ask, check whether you already belong to a Claude Console organization that has access. If you do, sign in to the Claude Console at https://platform.claude.com and switch to that organization, then reload the documentation page that you were viewing. If none of your organizations has access, the account team is the contact for the request.